**Can users get around the switch by asking Claude to edit a design system?**

*Admin here, Claude Desktop on third-party (3P). If I set `artifactsDesignSystemsEnabled` to `false`, the Settings page disappears. Can someone still tell Claude in a chat to edit the brand files?*

They can't. While design systems (brand and style templates for designs and slides) are turned off, Claude can't change a design system either.

With the feature on, Claude Desktop 20.10192.0 or later lets a user ask Claude to change a design system that they added on the computer, from a chat, a task, or a Code session that runs on that computer. Setting the key to `false` removes that ability along with the Settings page. The key itself requires Claude Desktop 19.9903.0 or later.